**Could resending an authorization code after a network timeout break a connection that was already created?**

It can't. For Linked billing (Claude Platform OAuth, beta), each authorization code works once, yet sending it again to `https://auth.claude.com/v1/oauth/token` after a timeout is safe, and two outcomes are possible.

If the original request never reached `auth.claude.com`, the code is still unused, and the retry succeeds provided you send it within the code's 5-minute life. If the original request did get through, the retry comes back as `invalid_grant` and changes nothing. In that second case, check whether the customer is linked, because the connection ID and tokens may have been in the response that you lost.